**Fast mode on Vertex in Claude Code**

Fast mode became available on Vertex in Claude Code 2.1.322, released November 10, 2026. The release covered three Vertex regions: global, us and eu. It also included a fallback: if Vertex refuses fast mode, Claude Code runs at standard speed instead. Fast mode on Vertex was the only change listed for version 2.1.322.